**`POST /v1/messages/count_tokens` run twice for an advisor request**

`POST /v1/messages/count_tokens` on the Claude API returns only the executor model's first-iteration input tokens when the request includes the beta advisor tool (`advisor_20260301`). A second count, with the same messages and `model` set to the advisor model (for example `claude-opus-5-6`), gives a rough estimate for the advisor. The equivalent calls are `client.beta.messages.count_tokens()` in Python, `client.beta.messages.countTokens()` in TypeScript and `ant beta:messages count-tokens` in the CLI.